**Q: What is the actual bar for leaving an expensive Claude tier out of a model × effort cost search?**

Two conditions must both hold. The search grid has model tiers as rows and effort levels as columns, and each cell is one configuration. The cost-plausibility screen moves a tier out of the grid only when:

1. No projection within the documented error band brings its low-effort cell under the medium-effort cell of the next tier down. Measured projection errors have run ~2× optimistic and 2.8× pessimistic.
2. No measured or reported token-economy evidence (a smarter tier using fewer tokens per task) suggests the tier closes that gap in your workload's regime.

An excluded tier moves to the above-grid extension, where it serves as a quality probe instead of a cost candidate. If either condition fails, the tier stays in the grid.